A logistics analyst, Ravi, uses a shipment dashboard that a colleague built for claude.ai. One week of shipments displays fine. A whole year never fills in, even though the tool call is listed in the chat.

The dashboard is an MCP App, an interface that draws on an MCP tool's result, and the size of that result is the likely cause. In claude.ai and Claude Desktop, when a tool result exceeds approximately 150,000 characters and Claude's code execution sandbox is active, Claude writes the result to the sandbox filesystem instead of passing it inline to the conversation. The app then receives a pointer to the stored file rather than the structured content it needs, so it never hydrates, meaning it never fills with its data.

Ravi's colleague can fix this by keeping the initial result lean, for example by returning a summary or the first page.